A new coffee shop opened two blocks from Yuki's café, and she wonders how rival businesses show up when people nearby search. Her nephew, who is helping her set up Claude, wants the exact names of the tools that deal with rivals so he can recognize them.

Competitor intelligence is one of the areas named in the Claude marketplace listing for the Local Falcon plugin, and two listed tools concern competitor reports:

```
getLocalFalconCompetitorReports
getLocalFalconCompetitorReport
```

The two names differ only in the final "s". Both begin with `get`, which sets them apart from other Local Falcon report pairs such as `listLocalFalconTrendReports` and `getLocalFalconTrendReport`, where the plural tool begins with `list`. Yuki's nephew should therefore look for `getLocalFalconCompetitorReports` as the plural form.